**I had it in my notes that refusal fallback and Enterprise Frontier Safeguards are missing when Google Cloud fronts the Claude API. Should I update them?**

Update them, at least for Claude Models on Google Cloud (Anthropic managed). That offering supports classifier refusals and streaming refusals, neither marked beta. Classifier refusals come with three options, each in beta: server-side fallback, client-side fallback and fallback credit.

Enterprise Frontier Safeguards is available in beta. So are two features grouped under it, Enterprise Frontier Safeguards for customer traffic and the Safety Cases API. One access detail for the Safety Cases API: among the three predefined IAM roles, only `roles/claude.admin` allows its calls, and it uses the base URL without the workspace.